**Making a Claude request that can be resumed later**

For a long Claude API response to be able to pause and continue, the opening request has to ask for that. Alongside the user message, the request body includes:

```json
"resumption": {"type": "enabled"}
```

The request also carries the header `anthropic-beta: resumption-2026-10-08`. No token is sent at this stage. Together, the header and the parameter turn on the beta feature known as Resumable Messages.